**Sorting prompt files into folders**

Noor, a frontend developer, has collected so many saved prompts in her project's `.claude/commands/` folder that she wants to group them by topic. She wonders what she'll type afterwards.

These files are Claude Code custom commands. They have been merged into skills, but existing files keep working. A file directly under `.claude/commands/` takes its command name from the file name without the extension. A file in a subdirectory gains a prefix: the subdirectory path relative to `commands/`, with each `/` replaced by `:`.

```
.claude/commands/deploy.md              → /deploy
.claude/commands/frontend/component.md  → /frontend:component
```

Once Noor moves `component.md` into `frontend/`, she types `/frontend:component` where she used to type `/component`. Each deeper folder level adds another colon-separated segment, so she tells her teammates the new names before reorganizing.